**Q: Can a Claude Managed Agents agent farm work out to copies of itself? And if I override its config when creating the session, who picks that up?**

Yes. Add `{"type": "self"}` to a `predefined_agents` list, under `subagents` or `workflows` in the `multiagent` block, and the agent lists itself so that its copies can do the work.

Agent configuration overrides supplied at session creation reach the agent that the session runs and also these `self` copies. Entries that point to an agent by ID, such as `{"type": "agent", "id": agent.id}`, are left untouched by those overrides.

This describes the `multiagent_20261001` type in the Managed Agents beta (header `managed-agents-2026-04-01`). That type isn't offered on Amazon Bedrock.